Darnell maintains a shipment-tracking service and upgraded the Anthropic C# SDK from 10.4.0 to 12.0.0. The build broke on several lines where his code took data from an SDK property and altered it in place. The cause is a breaking change that version 11.0.0 (2025-12-01) and version 12.0.0 (2025-12-10) both listed: client properties switched to readonly types, meaning types whose contents are read but not changed. Stopping at 11.0.0 would not spare him the work, because that release carried the same change. Darnell should rewrite those lines to copy the data into his own objects before editing it. Both releases also listed a performance improvement: `HttpResponse` used asynchronous deserialization, which is the step that turns a response body into C# objects.